**Q: Which Claude model IDs still take a manual thinking budget?**

Five models support extended thinking, the legacy Claude Platform mode that uses `thinking.type: "enabled"` with `budget_tokens`:

- `claude-mythos-preview`
- `claude-haiku-4-5-20251001`
- `claude-opus-4-6`
- `claude-sonnet-4-6`
- `claude-opus-4-5-20251101`

On the Claude API's Messages API, the status is Available for Claude Mythos Preview, Claude Opus 4.5 and Claude Haiku 4.5, and Deprecated for Claude Opus 4.6 and Claude Sonnet 4.6. Cloud platforms differ: Amazon Bedrock and Microsoft Foundry (hosted on Azure) offer it for Claude Haiku 4.5 only, while Amazon Bedrock (bedrock-runtime) also has Claude Opus 4.5, Claude Opus 4.6 and Claude Sonnet 4.6. Claude 4.7 and later models return a 400 error.